Prompt caching reads fall into three price tiers, each a percentage of the model's own base input price.

* **2.5%:** Claude Fable 5.2, Claude Mythos 5.2, Claude Fable 5.1, and Claude Mythos 5.1.
* **5%:** Claude Opus 5.6, Claude Opus 5.5, Claude Sonnet 5.6, and Claude Sonnet 5.5.
* **10%:** the other Claude models.

A cost estimate therefore needs the tier of the specific model being called.